A name shaped like `plugin:subdir:agent-name` indicates a Claude Code plugin agent organized with subdirectories, while a bare `agent-name` is the form for a single plugin. The author does not have to assemble either form, because agents are namespaced automatically. Both patterns are described under agent organization in the agent-development skill, which ships in the plugin-dev toolkit in anthropics/claude-plugins-official.